The Anthropic account team handles two kinds of contact about a whole-application user profile, the one profile that covers an application for Enterprise Frontier Safeguards (EFS) on Claude Platform. You ask them when requesting EFS approval, and you ask them again when following up on it. Customers who have no account team contact the Anthropic sales team at https://claude.com/contact-sales instead.